Omar, an IT administrator at a travel company, pushed a release check to every engineer through the admin console. The next morning all releases were blocked. He had delivered the entry pointing at `/opt/example-corp/claude-hooks/release-gate.sh`, but no laptop had that file, and his entry set `"onFailure": "block"`, which blocks the call when the script can't start (it needs Claude Code 2.1.295 or later).

Claude Code managed settings delivered from the admin console can carry a `hooks` entry, the JSON naming which script runs before Claude acts. They cannot carry the script file itself. The fix is to split delivery: the console distributes the settings, and mobile device management (MDM) installs the script on each machine, at the absolute path the entry names, in a folder only an administrator can write to.